An open-source maintainer works through issues with an assistant and sometimes steps away for coffee. After those breaks, the next turn costs much more than usual.

The prompt cache, which stores the repeated prefix of a request, has a 5-minute and a 1-hour duration. A pause that outlasts the short one forces a rewrite, while the long one has a higher write price. In Anthropic's 20-issue triage measurement, the two broke even when about 3% of turns followed such a pause:

| Model | Break-even share of turns |
| --- | --- |
| Claude Sonnet 5 | about 3.3% |
| Claude Opus 5.5 | 3.1% to 3.2% |
| Claude Sonnet 5.5 | about 3.1% |

Each figure is a median across sessions. The maintainer can log the gaps between requests and count the share longer than 5 minutes. Above the break-even, the 1-hour duration beats the plain 5-minute one; below it, the 5-minute duration is cheaper.